A freelance developer built a recipe-scaling app for Claude with the MCP Apps SDK and never writes the `tools/list` response by hand. She wants cooks to open the app directly, without a chat request, and isn't sure where the setting goes when the SDK registers her tools.

The setting is a global entry point, a mark that lets Claude list an MCP App on the Artifacts page. With the MCP Apps SDK, she passes the `_meta` object to `registerAppTool()`. The object needs both `ui.resourceUri` and the `openai/ui` key with its `entrypoints` list:

```json
{
  "ui": { "resourceUri": "ui://recipes/home" },
  "openai/ui": { "entrypoints": [{ "type": "global" }] }
}
```

Her connector must be remote and either Verified or custom. Her users also need the unified Claude experience and an organization with access to entry points.